A tester on Lucas's team presses Cancel the instant a new chat opens, before the agent has begun any work. The opening message shows up as pending, yet no answer ever follows, and she files it as a hang.

The TypeScript Agent SDK defines this case. If `interrupt()` is called before a session's first turn starts, Claude Code aborts that turn as soon as it starts. The messages in that turn that are listed in `still_queued`, the interrupt receipt's array of pending user message UUIDs (Claude Code v2.1.205 or later), get no response.

Once the first turn has started the rule differs, since listed messages are then processed after the interrupt unless cancelled. Lucas removes the spinner for the early case. He also avoids resending, because a listed message that isn't cancelled enters the conversation even without a response.